About 100 prompt tokens is the amount to budget for each simple sample input shown to Claude in a tool definition, meaning one with a few flat values. The figure rises to roughly 200 when the sample has nested objects. By that estimate, three nested samples add around 600 tokens to the prompt. These costs apply to the Claude API's tool use examples, which are set through `input_examples`.